A game studio's tools programmer is designing a database table that records the repositories attached to agent sessions. Before naming columns, he wants to see what a lookup of one repository returns.

Get Session Resource, a beta Claude API endpoint for Managed Agents (`GET /v1/sessions/{session_id}/resources/{resource_id}`), has an example 200 response for a GitHub repository. It contains seven fields: `id`, `created_at`, `mount_path`, `type`, `updated_at`, `url` and `checkout`.

```json
{
  "id": "sesrsc_011CZkZCKr6eXym1gWMPdQiu",
  "created_at": "2026-03-15T10:00:00Z",
  "mount_path": "/workspace/example-repo",
  "type": "github_repository",
  "updated_at": "2026-03-15T10:00:00Z",
  "url": "https://github.com/example-org/example-repo",
  "checkout": {
    "name": "main",
    "type": "branch"
  }
}
```

The top-level `type` is `"github_repository"`, and `checkout` is a nested object. He models his table on these fields, noting that this sample covers only repositories; the endpoint can also return file and memory store objects.